**Q: My agent has a couple of custom tools, and I'd like a permission setting on them the way the toolsets have one. Does the Anthropic Terraform provider support that?**

It does from version 0.2.0 (2026-12-15). That release added `permission_policy` to custom tools on both `anthropic_beta_agent` and `anthropic_beta_bedrock_agent`, working like it does on the toolsets. Three values are accepted: `{ always_allow = {} }`, `{ always_ask = {} }` and `{ auto = {} }`. On a custom tool it is written as an object:

```hcl
permission_policy = { always_ask = {} }
```

Leaving it out has different effects by resource: `anthropic_beta_agent` applies `{ always_allow = {} }`, while on `anthropic_beta_bedrock_agent` the service fills in the policy.